The claude.ai notification center and the Activity Feed both report a trip of the Inference hooks circuit breaker, which halts enforcement after sustained failures of a Claude Enterprise organization's AI security server. Administrators get the notification. The feed gets a single `inference_hooks_circuit_breaker_tripped` activity for the trip, however many requests it affects. A security team or vendor can build an alert on that activity in monitoring they already operate, for example a SIEM that ingests the feed. The activity is written only if the Compliance API is enabled for the organization.